**When the logs show nothing but a login was under way**

While on the phone with a telecom reseller's service desk, a programmer mentions that he was halfway through logging in to Claude Code when his account was reset. The desk's automation sees no new login in the logs and marks the case done.

That check isn't sufficient. With the Claude Enterprise Admin API's beta request `POST /v1/organizations/users/{user_id}/sign_out`, a sign-in that is already under way can finish during the request or up to 5 minutes after it. If the audit log export or the Activity Feed shows the person signing in afterward, the request should be sent again. Sign-ins to apps such as Claude Code aren't recorded in either place.

In this case the automation should wait 5 minutes and repeat the call, with its `write:members` key and the header `anthropic-beta: admin-user-sign-out-2026-10-08`. Repeating it is safe.